A machine learning engineer at a logistics company is sketching how raw shipping manuals should travel from file to searchable index. She wants to know which stages she gets from one tool and which of them she can skip.

Unstructured Transform, a plugin in the Claude marketplace, runs a configurable pipeline with four stages. It first partitions documents into structured elements. It can then enrich those elements with vision-language passes, a step that the listing marks as optional. Next it chunks the content for retrieval, and finally it generates embeddings for a vector store. For her manuals, the same plugin covers the path from the original file to embeddings, and she decides whether the vision-language enrichment runs along the way.